Bartek, a backend developer on Debian, has downloaded and verified the Claude Code signing key at `/etc/apt/keyrings/claude-code.asc`. What remains is telling apt where the package lives, and deciding how fresh he wants it.

To use the Claude Code apt repository's `stable` channel on Debian or Ubuntu, he registers it and installs:

```bash
echo "deb [signed-by=/etc/apt/keyrings/claude-code.asc] https://downloads.claude.ai/claude-code/apt/stable stable main" \
| sudo tee /etc/apt/sources.list.d/claude-code.list
sudo apt update
sudo apt install claude-code
```

If he prefers every release as soon as it ships, he needs the `latest` channel, and two things change in the `deb` line: the URL path and the suite name that follows it.

```bash
echo "deb [signed-by=/etc/apt/keyrings/claude-code.asc] https://downloads.claude.ai/claude-code/apt/latest latest main" \
| sudo tee /etc/apt/sources.list.d/claude-code.list
```

With either channel, this installation does not auto-update through Claude Code; Bartek upgrades it with apt.